**I'm new to this. If I tell CodeWords what I want automated, do I then have to take the code somewhere and deploy it myself?**

No, deployment is part of the conversation. In CodeWords, Agemo's AI workflow automation platform, a user describes an automation in plain language, and the product then does three things: it interprets the request, generates the necessary code and deploys it. All three steps happen through the chat. To work out what the user wants to build, CodeWords combines Claude's code generation with what Anthropic's case study calls surrounding context intelligence.